# Comparing Zoom Apps SDK Events: Participants Versus the Current User

The events reference in the zoom-apps-sdk skill of the partner-built Zoom plugin for Claude (anthropics/knowledge-work-plugins on GitHub) lists several Zoom Apps SDK events about people in a meeting. Some describe participants, and others describe the current user. The table sets them side by side.

| Event | Concerns | Fires when | Fields provided |
|---|---|---|---|
| `onParticipantChange` | Participants | Participants join or leave | `participants`, `action` |
| `onActiveSpeakerChange` | Participants | The active speaker changes | `participantId`, `screenName` |
| `onReaction` | Participants | A participant sends a reaction | `participantId`, `reaction` |
| `onMyUserContextChange` | Current user | Role, name, mute status and so on change | `role`, `screenName` |
| `onMyMediaChange` | Current user | Audio or video status changes | `audio`, `video` |

Among the participant events, `onParticipantChange` delivers an array: each entry in `participants` has a `participantId`, a `screenName` and a `role`, and `action` is either `'join'` or `'leave'`. The speaker and reaction events each carry one `participantId`, paired with a screen name in the first case and the reaction in the second.

For the current user, `onMyMediaChange` returns two small objects. Its `audio` field has the shape `{ muted: true/false }`, and its `video` field has the shape `{ started: true/false }`.

One more event follows the user's location. `onBreakoutRoomChange` fires as the user moves between breakout rooms. Its example handler reads no fields from the event and holds only an instruction:

```javascript
zoomSdk.addEventListener('onBreakoutRoomChange', (event) => {
  // Re-fetch meeting UUID and state for new room
});
```